To bulk-create Zoom meetings through the API, an integration should spread them across multiple host users. The reason is a per-user cap of 100 meeting or webinar create and update operations a day, which covers all the Meeting/Webinar IDs that one user hosts taken together. Both the cap and the workaround are described in "Rate Limiting Strategy", a page of the Zoom plugin in Anthropic's knowledge-work-plugins repository.